A language-tutoring app has two modes. Vocabulary mode gives Claude a dictionary function, while free conversation sends no functions at all and sets `tool_choice` to `none`. The developer's cost script charges both modes the same fixed overhead, and he wonders whether conversation mode is being overcounted.

It is. The Claude API automatically adds a system prompt that enables tool use when a request uses `tools`, and the per-model token counts for that prompt assume that at least one tool is provided. With no `tools` in the request, a tool choice of `none` uses 0 additional system prompt tokens.

His script should therefore check whether tools are present. If the dictionary function is included, the model's count applies even under `none`; on Claude Sonnet 5.6 that is 285 tokens. If no tools are sent and the choice is `none`, the overhead is 0.